`httpx.Headers`, `httpx.URL`, `httpx.Request` and `httpx.Response` are the four old class names to update when they describe objects returned by `anthropic` Python SDK 1.x. The SDK now hands back types from `httpx2`, the maintained `httpx` fork, so a project that upgrades by editing imports rewrites each `isinstance` check or annotation to the same-named class there: `httpx2.Headers`, `httpx2.URL`, `httpx2.Request` and `httpx2.Response`.

```python
import httpx2

def summarize(request: httpx2.Request, response: httpx2.Response) -> None:
    ...

def record(url: httpx2.URL, headers: httpx2.Headers) -> None:
    ...
```